# How to Count Members per Organization with One Python Pager

List organizations and List organization users in the Claude Compliance API paginate the same way, so a single generator can serve both. While `has_more` is `true`, the `next_page` token goes back unchanged as the `page` query parameter. A last page shows `"has_more": false` and `"next_page": null`. The Activity Feed's `before_id`/`after_id` cursors are a separate scheme that the directory endpoints don't use.

```python
import os
import requests

BASE = "https://api.anthropic.com/v1/compliance/organizations"
HEADERS = {
    "x-api-key": os.environ["ANTHROPIC_COMPLIANCE_ACCESS_KEY"],
    "anthropic-version": "2026-10-21",
}
LABELS = {
    "claude_enterprise": "claude.ai Enterprise plan",
    "claude_team": "claude.ai Team plan",
    "claude_platform": "Claude Console",
}

def records(url, **params):
    while True:
        resp = requests.get(url, headers=HEADERS, params=params)
        resp.raise_for_status()
        body = resp.json()
        yield from body["data"]
        if not body["has_more"]:
            return
        params["page"] = body["next_page"]

for org in records(BASE):
    kind = LABELS.get(org["organization_type"], "other")
    members = records(f"{BASE}/{org['uuid']}/users", limit=500)
    print(org["name"], kind, sum(1 for _ in members))
```

The outer loop visits every organization the Compliance Access Key covers, oldest `created_at` first. Each record has `uuid`, `name`, `created_at`, and `organization_type`, and the endpoint takes `limit` and `page`.

`LABELS.get` sends both `null` and unrecognized types to "other". The field is `null` for other kinds of organization, such as a claude.ai organization on another plan, and Anthropic can add values that should be treated the same way.

The inner call returns active members only, sorted by organization join date ascending. Each has a `user_...` `id`, `full_name`, `email`, `organization_role`, and `created_at`. That call requires `read:compliance_user_data`, while listing organizations requires `read:compliance_org_data`.